A gardening subscription site's Python job requests a month-by-month almanac and needs a check that tells a continuable pause from a finished answer.

Resumable Messages (Claude API beta) exposes this in `stop_details`. Read `resumption` only for the types `"max_tokens"`, `"server_timeout"` and `"pause_turn"`, and resume only if its type is `"available"`. Here `paused` is the final message of a first `client.beta.messages.stream` call with `resumption={"type": "enabled"}`, and `messages` is the list it sent:

```python
resumption = None
if details := paused.stop_details:
    match details.type:
        case "max_tokens" | "server_timeout" | "pause_turn":
            resumption = details.resumption

if resumption and resumption.type == "available":
    if paused.content:
        messages.append({"role": "assistant", "content": paused.content})

    with client.beta.messages.stream(
        model="claude-opus-5-6",
        max_tokens=32768,
        messages=messages,
        resumption={"type": "enabled", "token": resumption.token},
        betas=["resumption-2026-10-08"],
    ) as stream:
        resumed = stream.get_final_message()
```

The assistant message is appended only when `paused.content` is non-empty. This resumes once. For another round, add new blocks to that same assistant message and use the new token.